**Q: A colleague vanished from our Claude organization last week. Can the logs tell me whether they quit or were removed? And would I see anything about the projects they'd shared?**

Yes to both. The Compliance API's activity feed (`GET /v1/compliance/activities`) separates the two exits: `org_user_left` means the user removed themselves, and `org_user_deleted` means the user was removed from the organization.

For shared work, look for `org_user_shares_retained`. It records that a member left or was removed while projects, skills, plugins or chats they had shared were still shared, and that those shares were kept.

```http
GET /v1/compliance/activities?activity_types[]=org_user_left&activity_types[]=org_user_deleted&activity_types[]=org_user_shares_retained
```